**`/plugin` and Customize > Plugins as rollout checks**

`/plugin` in Claude Code and **Customize > Plugins** in claude.ai confirm that a Team or Enterprise organization's plugin rollout worked. On a developer's machine, start Claude Code and run the command, which lists the marketplace and the plugin:

```
/plugin
```

In claude.ai, a member opens **Customize > Plugins** and checks that the plugin appears. If the sidebar shows **Plugins** instead, the member opens **Plugins**.